The `description` field in an Agent Skill's `SKILL.md` frontmatter is what makes Skill discovery possible. It should cover two things: what the Skill does, and when to use it, stated as specific triggers or contexts. The wording should be specific and include key terms. The description below names the capabilities first and then gives triggers such as Excel files and .xlsx files.

```yaml
description: Analyze Excel spreadsheets, create pivot tables, generate charts. Use when analyzing Excel files, spreadsheets, tabular data, or .xlsx files.
```